**Q: I'm fairly new to Linux. A teammate sent a Claude Code link starting with `claude-cli://` and said to launch it from my shell. How?**

Run it through `xdg-open`, which most Linux desktop environments provide:

```bash
xdg-open "claude-cli://open?repo=acme/payments&q=review%20open%20PRs"
```

What your teammate sent is a deep link, a URL that opens Claude Code in a new terminal window. `xdg-open` hands it to the handler Claude Code has registered on your machine, so send a prompt in an interactive `claude` session first if you never have. When it works, a new terminal window appears with Claude Code running and the prompt pre-filled.

If the shell reports that `xdg-open` isn't found, install the `xdg-utils` package, for example with `sudo apt install xdg-utils`. Without a desktop environment, `xdg-open` may have nothing to dispatch to.